# How to open a limited-network environment to one host and run a session in it

This procedure uses cURL against the Managed Agents API (beta `managed-agents-2026-04-01`). `HEADERS` is a Bash array holding `Content-Type: application/json`, `x-api-key`, `anthropic-version: 2026-10-21` and `anthropic-beta: managed-agents-2026-04-01`.

**Step 1: create the environment.** Post a `name` and a `config` to `/v1/environments`. The `config` sets `type` to `cloud` and describes network access in `networking`. With `limited` networking, specific hosts are listed in `allowed_hosts`, an array that sits inside `networking` next to the two `allow_` flags.

```bash
curl -X POST https://api.anthropic.com/v1/environments \
  "${HEADERS[@]}" \
  -d '{
    "name": "restricted-env",
    "config": {
      "type": "cloud",
      "networking": {
        "type": "limited",
        "allow_package_managers": true,
        "allow_mcp_servers": true,
        "allowed_hosts": ["api.example.com"]
      }
    }
  }'
```

**Step 2: start the session.** Supply an agent that was already created, here `agent_abc123`, and the environment's ID in `environment_id`.

```bash
curl -X POST https://api.anthropic.com/v1/sessions \
  "${HEADERS[@]}" \
  -d '{
    "agent": { "type": "agent", "id": "agent_abc123", "version": 1 },
    "environment_id": "env_abc123",
    "async_tools": { "type": "enabled" }
  }'
```

The reply includes the new session's `id`, for instance `sesn_abc123`.

**Step 3: open the trace.** Put that ID at the end of the trace address: `https://platform.claude.com/workspaces/default/agents/sessions/sesn_abc123`. The `default` segment is right only for an API key in the Default workspace. For a key in any other workspace, write that workspace's ID in its place.